**Briefing: How Media Enters and Leaves Picsart Media Studio**

*Subject.* Picsart Media Studio is listed as a plugin in the Claude marketplace on claude.com. It lets users create, edit and render videos and images in Claude.

*Bringing media in.* One of the plugin's stated uses is working with the user's own media. A photo can arrive in two ways, as an upload or as a file picked from the user's Picsart Drive. The listing's example covers both:

> "Upload a photo or pick one from my Picsart Drive and put it in a heart-shaped frame."

*Checking and rendering.* Previewing and exporting is another stated use. Its example prompt asks the plugin to show a few frames first and then to render the work as an MP4 and a GIF, so a single request covers a preview and two file formats.

*Keeping the work.* Results can be saved to the user's Picsart Drive. Each result is an editable scene, meaning that the user can refine it and render it again.

*Related tool names.* Four entries in the plugin's tool list use words tied to these stages:

```
picsart_media_drive_list
picsart_media_drive_save
picsart_media_export
picsart_media_job_status
```

The first two pair "drive" with "list" and "save." The third is named for export, and the fourth is named for job status.